`[TUNE]` identifies discretionary edits in the list of applied changes that closes a `/claude-api hillclimb` run, an iterative effort to improve a Claude-powered app against a fixed eval. An edit with this tag improved the score, yet it remains a judgment call that the app's owner could reasonably turn down. Its counterpart, `[REQUIRED]`, covers fixes for something broken. Every applied change receives one of the two tags, which allows the diff to be accepted piece by piece.